**One month of cost per cost code in Python**

An eligible Claude Enterprise organization that wants December 2026 cost per `cost_code` value, counting chat and session tags (beta) along with projects, can ask the Usage and Cost Analytics API through the Python SDK. The environment variable `ANTHROPIC_API_KEY` holds the Analytics API key, and your tag key replaces `cost_code` everywhere. Amounts come back in cents. The method to call is `beta.organization.analytics.cost.list`:

```python
rows = anthropic.Anthropic().beta.organization.analytics.cost.list(
    starting_at="2026-12-01T00:00:00Z",
    ending_at="2027-01-01T00:00:00Z",
    group_by=["tags.claude_apps[cost_code]"],
    limit=1000,
)

for row in rows:
    value = (row.group.tags or {}).get("claude_apps", {}).get("cost_code")
    print(value, row.cost.amount)
```